A vineyard's tour-booking chatbot is being connected to the Claude API from Azure, and the setup notes have a blank labeled `<TENANT_ID>`. The developer also wonders whether the access rule must check that value separately.

The blank is the Microsoft Entra tenant ID, a prerequisite for Workload Identity Federation, which trades an Entra token for an Anthropic access token. The Azure portal shows it under **Microsoft Entra ID → Overview → Tenant ID**. A v2.0 token carries it in two places:

```json
{
  "iss": "https://login.microsoftonline.com/<TENANT_ID>/v2.0",
  "tid": "<TENANT_ID>"
}
```

Since the issuer URL in `iss` contains the tenant ID, the issuer already pins tokens to that tenant. A federation rule, the Anthropic-side check on a token's claims, therefore matches `tid` only when the team wants defense in depth.